**Q: What is Skyline? I saw it mentioned in a Claude Code write-up and couldn't tell what it does.**

Skyline is open source protein analysis software. Researchers use it to detect and quantify proteins in things like blood plasma and tissue, work that is vital for biomarker discovery, disease research and drug development. It has been in active development since 2008 and is maintained by its principal developer, Brendan MacLean, at the University of Washington's MacCoss Lab. The project is the subject of Anthropic's article "Onboarding Claude Code like a new developer: Lessons from 17 years of development," which describes how MacLean introduced Claude Code to Skyline's codebase with the same method he had used to train new developers in the lab.